A data analyst opens a workstation nobody has updated in a while and tries to sign in to Claude Code. The attempt ends at once, with no web address to visit:

```text
Failed to start OAuth callback server: Failed to start server. Is port 0 in use?
```

A coworker insists there should be a link and a code to paste. That behavior belongs to newer releases. Before v2.1.305, Claude Code stopped the sign-in as soon as it couldn't open the local port on `127.0.0.1` where the browser returns the result, and it showed no URL to sign in at. The line above is one example of the wording on those versions.

The analyst can update Claude Code and sign in again. If updating has to wait, signing in with a token or API key avoids the browser.